Felix syncs files to an object store whose keys can contain `..`, and his sandbox rejects those paths with 400. Anthropic's Sandbox Runtime (srt) refuses them because `network.ambiguousRequestTarget` defaults to `"refuse"` for targets that name another path once normalised. Two other values exist.

`"asSpelled"` forwards the client's spelling. The caller then takes on that its `filterRequest` callback holds for every reading an upstream may make: `/public/../admin` is `/admin` to one that resolves it. It needs Node, or Bun 1.4 or later, because an older Bun's HTTP client resolves dot segments on the way out.

`"normalize"` forwards the normalised target. A signature covering the path no longer verifies, and an upstream that takes paths literally, such as a store where `a/../b` is a key, acts on another resource than the client named. That rules it out for Felix's keys and leaves `"asSpelled"`.